**Decision Guide: Which Route to Take for Enterprise Frontier Safeguards**

Anthropic's Enterprise Frontier Safeguards (EFS) works by keeping data in cloud infrastructure under the customer's control instead of Anthropic's. The right first step toward it depends on who is asking and what they need.

**If you are acting for a company,** use the form in the Verification Portal. Companies can now apply for EFS there.

**If you are an individual,** use the form on the EFS page at claude.com (https://claude.com/form/enterprise-frontier-safeguards). Anthropic describes this route as registering interest, which is different wording from the application that companies submit through the Verification Portal.

**If you want more information,** contact your account team. Anthropic directs questions about EFS to that team.

**If you are planning around access,** keep two limits in view:

1. The claude.com page warns that completing its form does not guarantee your organization access to the controls. A submitted form should not be read as an approval.
2. The rollout is phased and covers eligible customers. EFS is reaching those customers in stages.

**If someone asks who would control the stored data,** the answer is the customer. Under EFS, the cloud infrastructure that holds the data is controlled by the customer's organization, and Anthropic is not the party controlling it.